**When a shell command can reach any allowed host**

On some devices, the network's own rules determine which hosts a shell command started by Claude Desktop on third-party (3P) can reach. The affected devices are Windows machines, and Linux machines that lack Claude Code's sandbox dependencies. Applying the Locked down security profile, the strictest example set of keys, does not change this, because the commands run outside a sandbox there. They come from Code sessions, so the remedy is to turn Code off on those machines.